Knowing which points to push on before a negotiation starts is the purpose of a contract tool described on the Claude Marketplace. The tool checks any agreement against the firm's own playbook and, by the listing's account, produces a redline in minutes. This is the contract review feature of Harvey, a legal AI platform powered by Claude.